**Finding the environment ID and getting its key**

Deploying a webhook-started self-hosted sandbox demo from claude-quickstarts, such as the Vercel one, calls for an environment ID of the form `env_...` and an environment key. The key is minted in the Console by opening Environments, choosing the environment and going to Keys. The ID is read with `jq`, using the path of the declaring file as the lookup key, and the agent's ID is found the same way:

```sh
jq -r '.resources["./environments/webhook-demo.yaml"].id' claude-lock.json
jq -r '.resources["./agents/webhook-demo.md"].id' claude-lock.json
```

Both values live in the lockfile, `claude-lock.json`.